**Switching to a self-hosted sandbox: what carries over**

A switch from a cloud environment to a self-hosted sandbox in Claude Managed Agents (beta) preserves five things: the agent definition, the credentials your application uses (an API key, AWS credentials, or Google Cloud credentials), your skills, your MCP servers, and your memory stores. One exception applies. On Claude Platform on AWS and Claude Models on Google Cloud (Anthropic managed), memory stores don't come along.